**One provisioning script, three platforms. What varies when creating an external key?**

The sample Create External Key requests for the Claude API, Claude Platform on AWS and Google Cloud (Anthropic managed) share the JSON body (`provider_config` plus `user_profile_id`), the path suffix `/v1/organizations/external_keys` and the header `anthropic-version: 2026-10-21`. Base URL and authentication change:

- **Claude API:** `https://api.anthropic.com`, with `Authorization: Bearer $ANTHROPIC_API_KEY`.
- **Claude Platform on AWS:** `https://aws-external-anthropic.$AWS_REGION.api.aws`, signed with AWS SigV4, and also sending `anthropic-workspace-id: $ANTHROPIC_AWS_WORKSPACE_ID`.
- **Google Cloud (Anthropic managed):** `https://claude.googleapis.com/v1/projects/$ANTHROPIC_GOOGLE_CLOUD_PROJECT/locations/global/claudeOrganization/invoke`, with a Bearer token from `gcloud auth application-default print-access-token`.

Claude Platform on AWS adds its own rules for `kms_arn`: alias ARNs are refused, and your organization's own key must be single-Region.